`send_message()` in Ruby, `Send()` in Go and C#, and `send()` in Python are the SDK thread helper's method for taking a turn on a Claude API message thread (beta). Behind it, the helper drops `system` and `tools` from continue requests and repeats the fixed fields, such as `model`, on every turn. Called with no messages, the method resumes a `pause_turn` stop, and it replays the conversation if that request returns a 404 error:

```python
thread.send()
```